A procurement officer still receives price lists from a sister office in the old `.xls` format. One arrives on an ordinary, untagged email, and he asks his admin whether Claude for Outlook will inspect the spreadsheet for a restricted tag, as it does with newer files.

It will not. With sensitivity label blocking on an Enterprise plan, Claude for Outlook does not read an attached PDF or current-format Office file whose Microsoft Purview label is blocked or unreadable. On an email that is not blocked, however, older `.doc`, `.xls`, and `.ppt` attachments are not checked. The rule differs in Claude for Excel, PowerPoint, and Word, where Office 97-2003 files cannot be attached while at least one label is blocked. To keep Claude away from such a message, the email itself needs a blocked label.